A contractor building a nightly job for an online bookshop has three AWS values exported in his shell: an access key ID, a secret access key and a session token. He wants the job to read the request caps of the shop's Claude workspace. Two of the values fit into curl's `--user` option, and he can't see where the third belongs.

On Claude Platform on AWS, the List Workspace Rate Limits request (from the beta API reference) passes the session token in the `x-amz-security-token` header, alongside the access key and secret key used for AWS SigV4 signing:

```bash
curl https://aws-external-anthropic.$AWS_REGION.api.aws/v1/organizations/workspaces/$WORKSPACE_ID/rate_limits \
    -H 'anthropic-version: 2026-10-21' \
    --aws-sigv4 "aws:amz:$AWS_REGION:aws-external-anthropic" \
    --user "$AWS_ACCESS_KEY_ID:$AWS_SECRET_ACCESS_KEY" \
    -H "x-amz-security-token: $AWS_SESSION_TOKEN" \
    -H "anthropic-workspace-id: $ANTHROPIC_AWS_WORKSPACE_ID"
```

The key pair stays in `--user`, separated by a colon, while `$AWS_SESSION_TOKEN` travels as its own header.